The `daily-production-report` skill in Anthropic's Claude for Manufacturing plugin produces a plant's morning production report from a consolidated dataset built out of the plant's systems and exports. It gives Claude two rules for absent data. If last night's export did not land, Claude reports the gap prominently and never silently reuses yesterday's data. If the data is partial because one line's export is missing, Claude reports on what is there and names what is missing, so that no section of the report quietly shrinks.